Anthropic's article "Best practices for prompt engineering for 2026" names four occasions for providing context in a prompt. Context belongs there when explaining the purpose or audience of the output, when clarifying why certain constraints exist, when describing how the output will be used, and when indicating what problem is being solved. The list accompanies the article's claim that explaining why something matters helps AI models understand a user's goals.